A production planner is puzzled by two reports. One line turns out scrap while its chart looks steady, and another makes only passing parts while the engineer calls it unstable. Both can be true, and the root-cause-capa skill in Anthropic's Claude for Manufacturing plugin states why: "Control limits are not specification limits." Control limits are computed from the process measurements, while specification limits mark what a part must meet to pass. A process can be inside spec and out of control, or in control and producing scrap. The skill calls confusing the two the most common error in this area and notes that it goes both ways. Its instruction to Claude in the SPC (statistical process control) drift check is to report against both sets of limits and label which is which.